The Compliance API's Security posture endpoint can stop answering for an organization: it has returned a 200 before, then returns a 404 on several runs of your daily check in a row. That pattern needs a person, once. Ask someone with access to the Security posture page whether the page was turned off for the organization. If it was not, contact your Anthropic representative. The organization might have been deleted, or your access, Security posture, or the endpoint might have ended for it.